**Asymmetric errors in a Claude cost search**

Much of the procedure for searching Claude model tier × effort follows from one question: which mistakes reveal themselves, and which stay hidden?

Consider the cost-plausibility screen, which decides what tiers enter the grid. Admitting a tier that turns out too expensive is a cheap mistake. The probe that enters it is the tier's cheapest cell, and a fail there prunes an entire effort column. Rejecting a tier that would have won is a silent mistake, and only the extension trigger, an upward probe that can follow a fail on the top row's low cell, may expose it. The screen is one-sided for this reason, and doubt resolves in favor of keeping the tier.

The same concern shapes how the screen projects cost. A tier's low-effort cell is estimated as its token prices times a billing texture (token profile) taken at low effort, which the round-0 diagnostic has already measured on the old model. A texture from a different effort overstates the low cell by roughly the effort ratio, and that bias falls on the silent-exclusion side. If the baseline's own-effort texture is all that exists, it gets discounted by the measured round-0 effort ratio first.

The entry rule likewise makes each result interpretable. The walk begins at the highest cost-plausible new-generation tier at low effort, the one corner where a pass prunes in one direction and a fail in the other. A fail at the bottom-left corner would leave two uphill paths, both needing a probe. Even complete failure of the top row is informative: the eval lies at or above the models' capability frontier, the upgrade concerns quality instead of cost, and the hunt for savings should stop with that stated.